An unpinned agent in Claude Managed Agents is one whose model configuration leaves out `inference_geo`, the data residency setting for where model inference runs. Such an agent follows the workspace's default inference geo on each request. A session can still get its own geography through a per-session `inference_geo` override, and the moment to supply that override is session creation. The values on offer are `"us"` and `"global"`.